A person who manages a global workforce through a Deel account and wants to act on it from inside Claude can use the Deel plugin. Its job, as Deel's listing describes it, is to link Claude with that account so that actions can reach the whole workforce. The entry appears among the plugins in the Claude marketplace under the name Deel, and its one-line summary reads "Manage your global workforce, right in Claude."